**Q: I'm new to this and I look after our team's setup. Apart from the faxes and contacts, does the Fax.Plus plugin give Claude any tools about people or numbers?**

It does. The Claude marketplace listing for Fax.Plus, a plugin for secure, cloud-based fax, includes six tools for users, members, numbers and tokens:

- The user tool is `get-user`.
- The member tools are `list-members` and `get-member-details`.
- The number tools are `list-numbers` and `get-number`.
- The token tool is `get-token-info`.

All six names begin with `get-` or `list-`. Members and numbers each have one `list-` tool and one `get-` tool, while users and tokens each have a single `get-` tool. The Fax.Plus listing names these tools without describing what each one returns.